Muting a user in a Zoom Video SDK app on Windows is done with `muteAudio(user)`, unmuting with `unmuteAudio(user)`, and audio begins with `startAudio()`. Resulting audio events arrive in the `onUserAudioStatusChanged` callback of the app's delegate. The Zoom plugin's "SDK Architecture Pattern" guide presents this as its 3-step pattern (get singleton, implement delegate, subscribe and use) applied to audio. All three methods are called on the singleton that `sdk->getAudioHelper()` returns, an `IZoomVideoSDKAudioHelper`.